Every new task asked a project coordinator to approve the same ticket-lookup tool again, and she was tired of clicking. The tool came from a plugin's remote MCP (Model Context Protocol) server, and her company ran Claude Desktop as a third-party deployment.

Claude Desktop v6.28899.2 (2026-11-19) added an "Allow for all tasks" choice for tools of a plugin's remote MCP server. It appeared in Chat and in Cowork's Manually approve mode, so she could pick it for the lookup tool in place of approving task by task.

The choice also covers unattended scheduled Cowork tasks, unless `mcpScheduledTaskApprovalLifetimeDays` is set. An administrator who doesn't want it offered turns it off by setting `mcpPersistentAlwaysAllowEnabled` to `false`, which would explain its absence if the coordinator couldn't find it.